An auction house is retiring the cataloging assistant it built for a closed estate sale. Several long cataloging runs are still in progress, so the developer added a flag in the app that hides the start button and hopes no other script launches one.

Archiving in Claude Managed Agents (beta) enforces this on the platform side. Once an agent is archived, new sessions cannot reference it, while existing sessions continue to run. In Python:

```python
archived = client.beta.agents.archive(agent.id)

print(f"Archived at: {archived.archived_at.isoformat()}")
```

The response sets `archived_at` to the archive timestamp. Java and PHP call the field `archivedAt`, and C# and Go call it `ArchivedAt`. Archiving cannot be undone, and it makes the agent read-only, so the API rejects later updates. Any last edits must go in beforehand.